**Unpinned MCP tool lists and the thinking block prefix check**

An unpinned tool list, in the Claude API's beta MCP connector, is one that hasn't been fixed to a recorded copy of the Model Context Protocol server's tools. If that list changes during a conversation, the next Messages API request can fail the prefix check on thinking blocks and get a 400 error. Pinning the list, available with the `mcp-client-2026-09-15` or `mcp-client-2026-11-21` beta header, keeps server changes from altering what Claude receives.